**Quick one: is there a simpler scan-plugins output than the full verdict array?**

There are two. Alongside `scanned`, which holds the full verdicts, the scan-plugins action in anthropics/claude-plugins-community provides `failed` and `result`. The `failed` output is a JSON array containing the names of plugins whose verdict has `passes:false`. The `result` output is a single value: `pass`, `fail` or `skipped`. A later workflow step that only needs to know which marketplace plugins failed Claude's policy review, or how the scan ended overall, can read these instead of parsing each verdict.